**Reporting usage by user or team on a cloud provider**

Breaking down usage by person or team in Claude Desktop on a third-party provider (3P) depends partly on which provider runs inference, since each has its own cost attribution tools. Per-user sign-in matters here too, because it gives every user an identity at the provider and shared keys don't. Organizations that manage settings in the Enterprise Admin Console have one more option, which stays disabled until an admin enables it: the console's usage analytics.